Mei has taken over a finance team's Slack channel from a colleague who is on leave. That colleague had given Claude several standing instructions in the channel, and one about report formatting now seems out of date. Mei assumes she must wait for the colleague to return, or file a ticket, before anything can change.

She can handle it herself. The team is using Claude Tag, the product for Team and Enterprise accounts that adds Claude to a channel in a team workspace like Slack. Claude Tag has a memory that holds important details and saved instructions, and anyone can read and update that memory by tagging Claude in the channel. Mei tags Claude and asks what it has saved, reads the answer, and then tags it again with the new formatting instruction.